Three entries under one tag, all sharing the same mechanism, trigger a promotion in Anthropic's On-Call Kit. So does an entry that has turned from a story into a procedure, a checklist that someone could follow cold. Either way, a pull request (PR) moves the lesson into the reference file for that failure class, as the kit's CLAUDE.md rule 9 specifies. A single pointer line takes the place of the old entries, a new entry documents the promotion, and the reference file's provenance leads back to the log. The `lessons.md` template names this rule "Graduation".